Every morning, Hannah edits her newsroom research script by hand to type in the day's date, because the assistant's instructions include it alongside the rules about when to search. Some mornings she forgets.

Her script calls the Claude API from Python, so it can generate the date each time it builds the system prompt. The Claude Cookbook "Tool choice" notebook (published May 15, 2024) does this with a Python f-string in its web search example, which runs on `claude-haiku-5-5` with `tool_choice={"type": "auto"}`, the setting that lets Claude decide whether to call a tool:

```python
from datetime import date

system_prompt = f"""
Answer as many questions as you can using your existing knowledge.
Only search the web for queries that you can not confidently answer.
Today's date is {date.today().strftime("%B %d %Y")}
If you think a user's question involves something in the future that hasn't happened yet, use the search tool.
"""
```

Hannah builds this string inside the function that sends each request and passes it as `system=system_prompt` to `client.messages.create`.